To begin sharing in a Zoom Video SDK for Linux session, code calls `startShare()`, or `startSharingExternalSource(shareSource)` when the content comes from an external share source. `stopShare()` ends it, and the bool from `isSharingOut()` reports the outgoing share state. The Linux guide of the Zoom plugin (anthropics/knowledge-work-plugins) makes all four calls on the share helper, `IZoomVideoSDKShareHelper`, which it gets from the SDK object `video_sdk_obj`:

```cpp
IZoomVideoSDKShareHelper* share = video_sdk_obj->getShareHelper();
bool isSharing = share->isSharingOut();
```